**Listing EFS storage buckets only returns 20. Where are the rest?**

*I'm writing an inventory script for the Amazon S3 buckets that we registered as customer-owned storage, and the list stops short.*

You're seeing the default page size. The Admin API endpoint `GET /v1/organizations/external_storage`, which lists your Amazon S3 customer-owned storage buckets for Enterprise Frontier Safeguards (beta), returns 20 results per page, with the newest at the top.

To get more in one response, pass `?limit=`, which allows as many as 1,000 per page:

```
GET /v1/organizations/external_storage?limit=1000
```

To move on to the following page, take the `next_page` value from the response and send it as `?page=` in your next request.